**Incident Review: A Plugin Connected and the Agent Began Failing**

**Background.** The coding agent calls the Claude API with Claude Fable 5.1. That model has preserved thinking: a replayed `thinking` block must match the `system` prompt, tool set and earlier messages that produced it. When the API enforces the check, a mismatch returns a 400 error by default.

**What happened.** Conversations ran normally until a user connected a plugin, and later requests then failed.

**Diagnosis.** We ran `prefix_diff.py`, the migration workflow's script for diffing consecutive request bodies in the parts that the check compares. It labels differences in the API's own vocabulary, and its `--scan` option, which greps a repository for common culprits, helped us search the code. Three edits turned up:

- The tool set changed mid-conversation.
- An existing tool kept its name, but its description was rebuilt.
- A block of tail state listing open files was re-rendered on every turn.

All three are Tier 2 (fixable) causes, a tier that also includes a per-turn reminder injected and then stripped. The remedy is the append-only recipe.

**Changes.**

- Tools now arrive through `tool_addition` and leave through `tool_removal`, and each tool's entry stays in `tools`.
- We are not using the `inline-tools-2026-09-15` beta, the only route by which a `tool_addition` can carry a new definition for a same-name tool. Each conversation therefore keeps the description bytes it first sent and accepts that they go stale. Offering the changed text under a new tool name was the alternative.
- The open-files list is appended as new turns, and earlier copies are never rewritten.